After a long weekend, a car-rental firm's exporter resumed from the positions it had saved on Friday, when a 503 stopped it. The transcript half could not continue. The listing half ran without complaint but came back missing sessions.

The two Claude Compliance API endpoints for local sessions (those run on users' machines) treat aged `page` values differently:

- **Messages endpoint:** cursors expire 24 hours after the first page of the walk.
- **List endpoint:** a page token older than 24 hours is still accepted. It is re-evaluated against the current retention boundary, however, so a parked walk can pass over sessions.

The list case is harder to notice because the request is accepted. One rule covers both: when retrying on a later run after a 503, discard the saved value and restart the walk without `page`. For transcripts, that means restarting each affected session's walk from its first page.